# Decision guide: batch, cache or fast mode for a Claude Opus 5.5 workload

Claude Opus 5.5 has a base price of $4 per million input tokens (MTok) and $20 per million output tokens. Three platform features change that price, each for a different kind of job.

**The job can be submitted as batch requests.** Choose the Batch API. It halves both rates, which works out to $2 input and $10 output per MTok.

**A single answer must be very long.** Choose the Message Batches API with the `output-300k-2026-03-24` beta header, which allows up to 300k output tokens where the synchronous Messages API stops at 128K for this model. The beta is not exclusive to Claude Opus 5.5: Claude Opus 5, Opus 4.8, Opus 4.7, Opus 4.6, Sonnet 5.5, Sonnet 5, Sonnet 4.6, and Haiku 5.5 support it as well.

**The same prompt content is sent repeatedly.** Choose prompt caching, provided the prompt reaches the 512-token minimum for Claude Opus 5.5. The prices on this model are:

| Operation | Price per MTok |
| :-- | :-- |
| 5-minute cache write | $5 |
| 1-hour cache write | $8 |
| Cache read | $0.20 |

Either write costs more than ordinary $4 input, and a read costs 5% of it. Content that is written and never read back therefore costs more than uncached input. The 5% rate belongs to this model's tier; other Claude models read at 10% or 2.5%.

**Output speed matters more than cost.** Choose fast mode, which produces faster output from Claude Opus 5.5 at premium pricing. Unlike batching and cache reads, it is a way to pay more for speed, not a way to save.